# Before and After: Replacing a Per-Skill Loop with One Claude API Call

A Python service prepares a sales deck with `claude-opus-5-6` and Agent Skills, which are folders of instructions, scripts and resources that run through the code execution tool. Its author assumed that a request could hold only one Skill.

**Before**

```python
for skill_id in ["xlsx", "pptx"]:
    response = client.messages.create(
        model="claude-opus-5-6",
        max_tokens=4096,
        container={
            "skills": [{"type": "anthropic", "skill_id": skill_id, "version": "latest"}]
        },
        messages=messages,
        tools=[{"type": "code_execution_20250825", "name": "code_execution"}],
    )
```

The team also has an uploaded Skill that the loop never used. To look up its ID, the author filters by skill type with the `source` parameter of the List Skills API, which also supports pagination:

```python
for skill in client.skills.list(source="custom"):
    print(skill.id, skill.display_name, skill.source.type)
```

**After**

```python
response = client.messages.create(
    model="claude-opus-5-6",
    max_tokens=4096,
    container={
        "skills": [
            {"type": "anthropic", "skill_id": "xlsx", "version": "latest"},
            {"type": "anthropic", "skill_id": "pptx", "version": "latest"},
            {
                "type": "custom",
                "skill_id": "skill_01AbCdEfGhIjKlMnOpQrStUv",
                "version": "latest",
            },
        ]
    },
    messages=[
        {"role": "user", "content": "Analyze sales data and create a presentation"}
    ],
    tools=[{"type": "code_execution_20250825", "name": "code_execution"}],
)
```

The loop is gone because the Messages API accepts several Skills in one request for complex workflows. Pre-built and custom Skills sit side by side in `container.skills`, and all three entries share the same shape. What distinguishes them is the `type` value (`"anthropic"` or `"custom"`) and the form of the ID: `xlsx` and `pptx` are short names, while the uploaded Skill has a long ID beginning with `skill_`. The `tools` list is unchanged, since both kinds depend on the `code_execution_20250825` tool.